A developer of a product-tagging service computes two numbers per round in a separate script: overall accuracy, and a tag-diversity figure that exists only for the run as a whole. He puts both on each version's entry in the eval report. Diversity is used, but his accuracy number has no effect.

That is intended in Claude's hillclimb eval report. In the hillclimb/v2 `state.json`, a `Variant` (one tested version) has an optional `metrics` map of shape `{ [metric_id]: number }`, reserved for summary-only metrics. Any metric that appears in `examples[].results`, the per-example rows, is ignored in this map, because the UI derives it from those rows. Accuracy is graded row by row, so the rows decide it. Only diversity belongs in the map:

```json
{
  "id": "v1",
  "metrics": { "tag_diversity": 7.2 }
}
```